**Which names label products in analytics rows?**

Five canonical Cost & Usage names label activity by product in the Claude API's beta organization analytics: `office_agent`, `chat`, `cowork`, `claude_code`, and `chat_cowork_unified`, which stands for Chat and Cowork unified (Cowork's features inside claude.ai chat). Anyone needing a surface-level split of an `office_agent` row finds it under that row's `office_metrics`. Not all five occur on every endpoint, and `office_agent` never appears on `/plugins`. After grouping by product, these names arrive in each row's `product` field.